# Troubleshooting a computer toolset driver (Anthropic Python SDK)

These entries apply to a driver for the beta `computer_toolset_20260801`, meaning your subclass of `BetaAbstractComputerToolset20260801` that performs desktop actions for the model.

**Clicks land in the wrong place.**
The coordinates the model sends are always in pixels of the full screenshot. They are not display pixels and not pixels of a `zoom` image. If your screenshots are scaled, the driver must convert each coordinate to display pixels. Check the reverse direction too: `cursor_position` must be reported in screenshot pixels, rounded to `int`. The capture size has to stay fixed for the whole session.

**The API rejects a screenshot.**
The image is probably over the model's image limits. The SDK never resizes an image, so the driver has to deliver one that fits.

**Zoomed regions show no extra detail.**
The driver may be cropping the scaled screenshot. Capture the `zoom` region at display resolution instead.

**An off-screen coordinate or an unreasonable value reaches the backend.**
The SDK validates the types in a tool's `input` but leaves the values to you. Raise `ToolError` (from `anthropic.tools`) for a coordinate outside the display, and do not clamp it to the edge. Do the same for any `duration`, `repeat` or `scroll_amount` your backend should not honor.

**Reproducing a problem without API calls.**
Build a `BetaToolUseBlock` by hand and pass it to the `tool_result()` method of your driver instance, `desktop`:

```py
from anthropic.types.beta import BetaToolUseBlock

desktop.tool_result(BetaToolUseBlock(
    type="tool_use", id="toolu_1", toolset_name="computer",
    name="left_click", input={"coordinate": [640, 360]},
))
```

Watch where the pointer lands, then change the coordinate to exercise the scaling and the bounds check.